Rule R2 in the math reference of Anthropic's `k12-lesson-differentiation` skill includes an engagement clause for the Below tier, the version of a lesson for students below proficiency level. Claude is told not to give interesting real-world problem contexts to the At and Above tiers while assigning procedural drill to Below. Every tier gets "The same scenario, the same hook — with different supports." The reference describes this as both a rigor requirement and an equity requirement.